**Telling a skipped question from an answered one**

If a user skips a clarifying question from the `AskUserQuestion` tool in the TypeScript Agent SDK, the application writes a description of the skip into the `answers` field:

```typescript
answers: { "Which database should I use?": "The user skipped this question" }
```

To separate that skip from an actual reply in `tool_use_result`, the application adds one more marker on the same question's entry in `updatedInput.annotations`. It should first check that `ask_user_question_unanswered_v1` appears in `SDKSystemMessage.capabilities`, and leave the marker out otherwise. The marker is the field named `unanswered`.